A mistaken domain or ID that gets saved during setup of an MCP tunnel in Claude Enterprise isn't permanent, because the stored value can be corrected afterward. Suppose an operator sets up the tunnel stack, the software that runs on the operator's own pods or hosts, and later notices the error. The instructions for that case are under the topic "Wrong domain or ID".